An insurance claims specialist has gone through the business rules extracted from a legacy system and disputed several. She wants to know that her objections will not be buried in the plan. In the code-modernization plugin, `/code-modernization:modernize-review` writes a person's verdicts on individual rules to `RULE_REVIEWS.json` / `RULE_REVIEWS.md`, and the modernize-brief command reads them if they exist.

A rule she marked `wrong` or `discuss` never enters the Modernization Brief's Behavior Contract, the behavior that must be proven equivalent, as settled behavior. Claude lists each such rule in section 7, Open Questions, together with her note. The phase that covers the rule's module is blocked on that question. A rule she marked `confirmed` counts as confirmed by a person.